**Glossary: the fields that describe a refusal on the Claude Messages API**

Refusal responses are stable on the Claude API, Amazon Bedrock, Amazon Bedrock (bedrock-runtime), Claude Platform on AWS, Claude Models on Google Cloud (both Anthropic managed and Google managed), and Microsoft Foundry. They cover `claude-fable-5-2`, `claude-mythos-5-2`, `claude-fable-5-1`, `claude-mythos-5-1`, `claude-fable-5`, `claude-mythos-5`, `claude-opus-5-6`, `claude-opus-5-5`, `claude-opus-5`, `claude-sonnet-5-6`, `claude-sonnet-5-5`, and `claude-haiku-5-5`.

**`stop_reason`.** On a 200 response, the value `"refusal"` marks the request as refused. Detection belongs on this field, never on `content`, `category`, or `explanation`.

**`stop_details`.** This object describes the refusal, and it is `null` for every other stop reason. Resumable Messages changes that: with the feature turned on, each response carries `stop_details`, and its `type` repeats `stop_reason`.

**`category`.** Program logic reads this value, and it has to accept values it has never seen.

**`explanation`.** This text is for showing to people. Code shouldn't parse it. When a refusal maps to no named category, `explanation` and `category` are both `null`, and that is their final value, not a placeholder.

**`fallback_credit_token` and `fallback_has_prefill_claim`.** This pair is present when the request uses one of the fallback credit betas.

**`recommended_model`.** Only requests that set `fallbacks` receive this field. It is a hint, and the request might not be valid for the model that it names.